**Q: Our Claude Code usage is bursty, busy in the afternoon and quiet overnight. With a self-hosted environment, must I keep runners up around the clock?**

Keeping them up is one of two options. Runners are the programs on your hosts that execute Claude Code cloud sessions, and you can start them yourself and leave them running. The alternative is the autoscaling orchestrator, which starts runners as sessions queue. The orchestrator is a second process that you host, so it is one more thing for you to run.

With either approach, you set the environment up once and it appears in the environment picker on every supported surface. Self-hosted environments are in public beta on Team and Enterprise plans and are off by default.